**`gcloud auth application-default print-access-token` for Delete a Vault**

The command `gcloud auth application-default print-access-token` supplies the credential in the curl call for the beta Delete a Vault endpoint on Google Cloud (Anthropic managed). Its output, a Google access token, is inserted into the `Authorization` header as a bearer token, and an Anthropic API key does not appear in the request:

```bash
-H "Authorization: Bearer $(gcloud auth application-default print-access-token)"
```